The arguments of `#[Constrained]`, the Claude PHP SDK attribute that adds constraints to properties of a structured outputs model (a class defining the JSON schema for Claude's response), fall into two groups of five. The API-enforced group is sent in the schema: `description`, `format`, `const`, `itemClass`, and `minItems`, the last with 0 or 1 only. The SDK-validated group is removed from the sent schema, appended to the description and validated against the response: `minimum`, `maximum`, `multipleOf`, `minLength` and `maxLength`.